Two groups keep asking the lone developer at a musical instrument retailer for help. Buyers want advice inside the store's app, and the operations staff want something that watches the business alongside them. He wonders whether Anthropic sells a finished service that he can simply switch on.

What fits is Claude for commerce, an open-source blueprint for building two agents on Claude. Its shopping agent is used by customers inside your app. Its merchant agent serves whoever runs the store, which can mean the company's own operations staff or the sellers on its platform.

He should plan for engineering work, though. Claude for commerce is a reference implementation, not a supported product and not a hosted service. The way to use it is to fork the code at github.com/anthropics/commerce-agents and adapt it to the retailer's own systems.